Showing `config.json` beneath a "Config" folder in Solution Explorer needs two entries in a Visual Studio project's `.vcxproj.filters` file. The filter itself is declared with `<Filter Include="Config">`, which contains a `<UniqueIdentifier>` element holding a GUID. The file is then attached to it with `<None Include="config.json"><Filter>Config</Filter></None>`. For projects using the Zoom Meeting SDK for Windows, this layout is required by `zoom-meeting-sdk-windows`, a skill in the Zoom plugin in Anthropic's `knowledge-work-plugins` repository.